**Searching the tunnel page for a rule ID**

A developer preparing to deploy an MCP tunnel with programmatic access needs the `fdrl_...` ID of the federation rule chosen at creation. The rule is org-level, so the tunnel keeps no record of it. The ID is listed on the **Rules** tab at `platform.claude.com/keys/workload-identity?tab=rules`, part of the Claude Console's Workload identity page. A neighboring tab on that page, **Issuers**, handles registration of the OIDC issuer for your identity provider. MCP tunnels on Claude Platform currently have research preview status.